Amara builds a research agent for a biology lab, and its users describe loose, multi-part jobs. She is unhappy with the tools her current search surfaces and wonders whether another model could read the task and do the picking.

That is the subagent-based strategy for tool discovery in a Model Context Protocol (MCP) host. In progressive discovery, the main model invokes a `search_tools` meta-tool instead of receiving every definition upfront, and the host decides how that search is answered. With the subagent strategy, a secondary model selects the tools for the task. It is often a small and fast model, such as Claude Haiku or Gemini Flash. The approach usually works very well, but it can be more costly than embedding-based search (vector similarity over tool descriptions) or keyword-based search (BM25, regex). Amara should weigh that possible extra cost before adopting it.